**`tool_search_tool_bm25` and `tool_search_tool_regex`**

These are the names of the two tool search tool variants in the Claude beta Messages API. The BM25 variant, `tool_search_tool_bm25`, takes a `type` of either `"tool_search_tool_bm25_20251119"` or `"tool_search_tool_bm25"`. The regex variant, `tool_search_tool_regex`, takes a `type` of either `"tool_search_tool_regex_20251119"` or `"tool_search_tool_regex"`. In each case the `name` is how the model calls the tool and how it appears in `tool_use` blocks.

```json
{"type": "tool_search_tool_bm25_20251119", "name": "tool_search_tool_bm25"}
```